# Troubleshooting: a Claude gift subscription that you can't find or redeem

**Symptom: The redemption email never showed up.**
Look in your spam or junk folder first. If the message isn't there either, contact the person who sent the gift and ask them to confirm the email address they used or to resend the gift link. If you have the gift code, you can also enter it directly at claude.ai/gift/redeem.

**Symptom: The gift went to one address, but your Claude account uses another.**
This does not block redemption. Any Claude account can redeem the gift, whichever email address received it, so sign in with the account on which you want the subscription.

**Symptom: You get an error during redemption.**
Make sure that you are signed in to Claude on the web rather than in the mobile app. The web is the only place where gift subscriptions can be redeemed.

**Symptom: You already pay for Claude through the iOS App Store or Google Play Store.**
An active subscription from either store has to end before a gift can be redeemed. The gift won't expire while you wait. Once the mobile subscription has ended, sign in to Claude on the web and redeem the gift there.

| What you see | First action |
|---|---|
| No email | Search spam or junk, then ask the sender. |
| Different email address | Sign in with the Claude account you want to use. |
| Error message | Move from the mobile app to the web. |
| Active App Store or Google Play subscription | Wait until it ends. |